**Sending a whole request body instead of separate flags**

When a Claude API request is easier to write as one JSON or YAML document than as many flags, hand the document to the `ant` CLI on standard input. The data has to be available as soon as `ant` launches. Shell constructs that meet this requirement are the `< file` redirect, the heredoc (an inline block closed by a delimiter), and the here-string `<<<"$body"`, which bash and zsh support.

```sh
ant beta:agents create < agent.yaml
ant beta:agents create <<<"$body"
```

Either line defines a Managed Agent (beta) from a body prepared beforehand.